Daniel runs the internal help desk at a mid-sized company, and his team handles its service requests in Freshservice. A colleague has suggested the Operations plugin from Anthropic's knowledge-work-plugins repository, and Daniel asks whether his service management system can be connected.

The relevant category is ITSM, which the plugin's files refer to with the placeholder `~~ITSM`, a stand-in for whichever service management tool the user connects. The one server included for this category is ServiceNow. Three products are listed as other options: Zendesk, Freshservice and Jira Service Management. Daniel's system therefore appears among the other options and is not an included server. That is workable because the plugin's workflows are written for categories, and any MCP server in the category works. Once he connects an MCP server for Freshservice, `~~ITSM` means Freshservice for his team.